Laying out a Java project that calls Claude through the Anthropic Java SDK follows a fixed order in the Claude API quickstart: directories first, then a build file, then code. The directories come from `mkdir -p claude-quickstart/src/main/java && cd claude-quickstart`. The code belongs in the project's Java source directory (usually `src/main/java/`) under the file name `QuickStart.java`. When Gradle is the build tool, its build file identifies the main class like this:

```kotlin
application {
    mainClass = "QuickStart"
}
```